**What happens to the stored turns after the last request?**

Within 1 hour of its last use, at the latest, a conversation that the Claude Messages API has been holding between requests is deleted. Until then it lives in memory only, under encryption with a key that the server manages, and durable storage never receives it. Those properties describe message threads (beta, header `message-threads-2026-08-12`), and they don't make the feature ZDR eligible, which it isn't. Other ZDR eligible features that you use are unaffected by your use of threads.